To tell the Claude API which organization invite to fetch, a caller of the Get Invite endpoint puts the invite's ID, as a string, in the last segment of the URL path.

```
/v1/organizations/invites/{invite_id}
```

No other part of that path varies between calls, because the endpoint has only one path parameter. That parameter, which carries the ID of the invite, is named `invite_id`.